A user of TinyFish, the web toolkit plugin in the Claude marketplace, may hit a bug, get confused by a setup step, find a feature missing, or want to pass along a doctor diagnostic report about their setup. Each of these can be filed in structured form as a GitHub issue on tinyfish-io/tinyfish-cookbook. The plugin component that creates that issue is called feedback.